Staff at a concert venue sort their inboxes with filters, and the operations manager asks that warnings about the seating-plan agents show up as "Box Office Bot". The developer drafts `from: Box Office Bot <bot@example.com>`.

That form doesn't fit `mail.from` (`CMA_MAIL__FROM`) on a self-hosted Claude Managed Agents server. The setting is the address that the server's emails come from, and a display name, the friendly label in front of the address, can't be part of it. Omitting the line isn't an option either. `mail.from` is required and has no default, and the server doesn't start without it once another `mail` setting besides the password is present.

A descriptive address gives the filters something to match:

```yaml
mail:
  host: smtp.example.com
  from: box-office-bot@example.com
  recipients:
    - alerts@example.com
```

The line goes in the settings file on Docker Compose and Kubernetes, followed by a restart.